Turning a feature on and having it covered by Anthropic's Business Associate Agreement (BAA) are two separate things on a HIPAA-ready Claude Enterprise plan. After the Primary Owner applies the HIPAA configuration to Claude Code (local mode) and Cowork (local mode), some features are off until an Owner enables them and remain outside the BAA afterward. One of these is Claude in Chrome, whose switch is found under Organization settings > Claude in Chrome.